**Sanitization of `description` and `input_preview`**

`description` and `input_preview`, the summary and argument fields of a Claude Code channel permission request, are sanitized by clients on Claude Code v2.1.211 or later before being relayed to the channel's MCP server. Claude Code neutralizes direction-override characters, invisible characters, and quote and angle-bracket lookalikes. It also folds each run of whitespace to a single space. Treat both fields as untrusted unless you control the client fleet. Channels are in research preview.